Jonas switched off user-added plugin catalogs last week, yet a developer just showed him a plugin from an outside catalog still running. He needs to find the gap.

In Claude Desktop on 3P, the key `userPluginMarketplacesEnabled` (since version 1.37937.0) controls whether users can add plugin marketplaces. It has three limits for Jonas to check.

First, it does not limit Claude Code in a terminal. Second, Claude Code managed settings usually win over it without `parentSettingsBehavior: merge`, so he should restrict marketplaces in those managed settings too. Third, the key applies only while the app runs in third-party mode, and a user who chooses Claude.ai at sign-in can leave that mode. The `deploymentMode` key is the way to prevent that.

Jonas asks the developer where the plugin ran and how she signed in, then closes whichever gap applies.